**Q: I want to add my own use case to the Claude Agent SDK workshop repo. Do I build the folder from scratch?**

No, there's a template for that. In anthropics/agent-sdk-workshop, the hands-on workshop materials for the Python Claude Agent SDK, the use-case exercises are called breakouts: attendees assemble pre-built tools and sub-agents into an agent. A new breakout starts as a copy of `extend/_template/`, placed at `02-breakouts/your-name/`, with `your-name` replaced by the name of your breakout:

```bash
cp -r extend/_template/ 02-breakouts/your-name/
```

All breakouts share one shape (`config.py`, `run.py`, `README.md` and `data/`) and use the same `_shared/` runner. After copying, you write the mock data, fill in `config.py`, design an edge case, write the README and list the breakout in `02-breakouts/README.md`.